An IAM role on the Google Cloud project is what the account behind Application Default Credentials must hold for the Anthropic Terraform provider to work with Claude Models on Google Cloud (Anthropic managed), selected by `platform = "google_cloud"`. For resources that act on the whole organization, the role has to be `roles/claude.admin`. Examples of such resources are `anthropic_workspace` and `anthropic_external_key`.